Rafael is sketching an admin screen for his software consultancy. It needs buttons to add an AI agent, browse the existing ones, edit one, retire one, and see its earlier revisions, and he wants to know which request sits behind each button.

Anthropic's beta API reference lists six agent endpoints that match:

```http
POST /anthropic/v1/agents
GET  /anthropic/v1/agents
GET  /anthropic/v1/agents/{agent_id}
POST /anthropic/v1/agents/{agent_id}
POST /anthropic/v1/agents/{agent_id}/archive
GET  /anthropic/v1/agents/{agent_id}/versions
```

In order, these are Create Agent, List Agents, Get Agent, Update Agent, Archive Agent and List Agent Versions. Creating and listing share one path and differ by HTTP method, as do getting and updating. Rafael's edit button sends `POST` to the agent's own path, his retire button sends `POST` to the `/archive` path, and the revision view sends `GET` to `/versions`.